**Coming from another API where a "reason" field meant failure. Does Claude's `stop_reason` signal that my request broke?**

No. In the Claude Messages API, `stop_reason` appears in the body of a successful response and tells you why generation stopped normally. That response contains a message. An abbreviated example:

```json
{
  "type": "message",
  "role": "assistant",
  "content": [{"type": "text", "text": "Here's the answer to your question..."}],
  "stop_reason": "end_turn"
}
```

A failed request looks different: it has an HTTP 4xx or 5xx status code and carries error details. Values such as `max_tokens` or `refusal` still need attention from your code, but in those cases the request itself succeeded.